Porting a plugin-access tool from Python to Go, a developer at a ticketing company searches the Go SDK for `installation_preference` and finds no match. A colleague on the PHP back office reports the same.

The Plugins API fields for installation settings, which control who can use an organization-owned plugin, are spelled differently by SDK:

| API name | Java, PHP | C#, Go |
| --- | --- | --- |
| `installation_preference` | `installationPreference` | `InstallationPreference` |
| `organization_installation_preference_inherited` | `organizationInstallationPreferenceInherited` | `OrganizationInstallationPreferenceInherited` |

The first field carries the setting's value: `required`, `auto_install`, `available` or `not_available`. The second shows whether the plugin follows its marketplace's default, and it becomes `false` once the `organization` target is set. The Go port therefore uses the capitalized names, and the PHP code uses the names that start in lowercase.

The Plugins API requires an Enterprise Admin API key and a Claude Enterprise organization. It is unavailable to Claude Console organizations and where HIPAA readiness is enabled.